**Stating the task even when the tool call is guaranteed**

A raw tweet sent as the user message contains no instruction about what to do with it. The recommended practice is to open with a line such as "Analyze the sentiment in the following tweet:" and to wrap the text in XML tags, as in the Python f-string fragment `<tweet>{query}</tweet>`. This advice holds even when the Claude API's `tool_choice` parameter, with type `tool` and a `name` like `print_sentiment_scores`, already forces the call. That forced mode runs on Claude Haiku 5.5 but ends in a 400 error on Claude Opus 5.5, Claude Sonnet 5.5 and Claude Fable 5.1.